**Q: My skill includes an Excel template. I believe that if I upload it with `source` in `anthropic_skill`, Terraform state holds a hash rather than the whole spreadsheet. Have I got that right?**

You have. In a `file` block of the Anthropic Terraform provider's `anthropic_skill` resource, `source` is the path of a file on disk to upload and is meant for binary or large files. Terraform state stores only that file's SHA-256.

```terraform
source = "${path.module}/files/template.xlsx"
```

The hashes appear in `source_sha256`, a read-only map of strings on the resource. It gives the SHA-256, as lowercase hex, of each file whose content comes from `source`, keyed by the file's `path`. A block that sets `source` doesn't also set `content`, since exactly one of the two is allowed.